Flashcards for a vocabulary app are built from `content[0].text`, a shortcut that worked on Claude Opus 4.7 because the app never requested thinking. After the switch to Claude Opus 5.6, card generation breaks.

On Claude Opus 4.8, 4.7, 4.6, 4.5 and 4.1, thinking is off unless a request asks for it. Claude Opus 5.6 has it on for every request, so the first content block of any response can be a `thinking` block rather than text. A stream handler that treats the first block as text breaks for the same reason.

Select blocks by `type`, never by position. In Python:

```python
for block in response.content:
    if block.type == "text":
        print(block.text)
```

Give streaming code the same check on each block's type.